**Two sessions running at once on the Helm chart for self-hosted Claude Managed Agents: same pod or separate pods?**

Separate pods. The `cma-sandboxes` Helm chart starts the worker for each session in a pod of its own, and the Docker Compose stack does the equivalent with one container per session's worker. A worker is the program that runs the agent's shell and file tools.

That separation matters because the worker does not isolate the agent's `bash` tool, which is a real shell with the worker process's permissions and network access. The container or pod supplies the isolation. A worker that you launch yourself, outside Compose or the chart, needs a disposable container or VM that holds nothing you need to protect.